**Q: I assumed the 1M context on Claude Opus 5 was a bigger tier above some smaller default, and that quality would fall apart near the end. True?**

Neither assumption holds. Claude Opus 5 has a 1M token context window, and that figure is both the default and the maximum. There is no smaller default beneath it and no larger size above it.

On quality, Claude Opus 5's instruction following, tool calling, and reasoning stay consistent throughout the window. Long-context work is one of the improvements over Claude Opus 4.8 that matter most for prompting, and that consistency covers the later portions of the window as well as the early ones.